**Q: I'm new to Claude for Manufacturing and handle the commercial side. What ends up on the Sales and Supply Chain pages, and what produces them?**

Both are command-center pages, the pages that the plugin's numbered chains feed when they run. The Sales page is fed by Chain 1 at quote release. It carries commercial performance for the period, with the intake record and the quote attached to the run. The Supply Chain page is fed by the sourcing half of Chain 5, and it carries the supplier signal and the sourcing package. Neither one is a live dashboard. In Claude for Manufacturing, Sales and Supply Chain are offered pages, produced in the conversation for the user to save or forward.